**Do I get any say over which model does web searches in Claude Code? I'd like it to be the same one I'm working with.**

You do, from Claude Code v2.1.349. `CLAUDE_CODE_WEB_SEARCH_MODEL` picks the model that runs WebSearch searches and summarizes the results in local sessions. It accepts three kinds of value: an alias such as `sonnet`, a full model ID, or `inherit`, which means the model that requested the search. For your case, use `inherit`:

```bash
export CLAUDE_CODE_WEB_SEARCH_MODEL=inherit
claude
```

If you name a model that the `availableModels` setting blocks, Claude Code ignores it. Should your choice appear to have no effect, check whether `availableModels` permits that model.